**`claude update` for a self-hosted Agent Proxy on a VM**

`claude update`, run as the proxy's account, updates the Claude Code behind a self-hosted Agent Proxy on a VM. Run it in your own terminal, from your own login:

```bash
sudo -u agent-proxy -H /var/lib/agent-proxy/.local/bin/claude update
```

It prints `Successfully updated from` with the old and new versions. This command and the other update commands target the `claude` named in `ExecStart` of the proxy's unit, its systemd service file. Substitute your unit's account and path if they differ from `agent-proxy` and the path shown.